**`permissionPrompts` (TypeScript Agent SDK)**

`permissionPrompts` decides who answers permission prompts in a TypeScript Agent SDK `query()` session. It accepts `'host'` or `'none'`, defaults to `'host'`, and requires Claude Code v2.1.259 or later. Under `'host'`, prompts go to the application's `canUseTool` callback, a custom permission function, or to the MCP tool named in `permissionPromptToolName`. Under `'none'`, calls that would have prompted are denied.

```typescript
const options = { permissionPrompts: "none" }; // default: "host"
```